**Surely a Google service account email identifies one account forever? I don't see why my Claude federation rule needs more.**

That assumption doesn't hold. Someone can delete a Google service account and later create a new one with the same email address. A Workload Identity Federation rule that checks only `email` has nothing to tell the two accounts apart.

The `sub` claim in the Google identity token closes that gap. It carries the service account's numeric unique ID, which Google never reuses, so a recreated account will not have the old number. Pin it next to the address in the rule's `match` block:

```json
"claims": {
  "sub": "104892101234567890123",
  "email": "inference-worker@my-project.iam.gserviceaccount.com"
}
```

With both claims pinned, the stable ID and the readable address must each match.